**What's the feature called that pins a conversation after server-side fallback kicks in?**

Sticky routing. On Claude Platform, server-side fallback lets another model take over a request that the requested model refused, and sticky routing then holds the later turns of that conversation on the model that produced the answer.

Suppose you request Claude Opus 5 with a `fallbacks` list containing `claude-opus-4-8`, its only permitted fallback model. If Claude Opus 5 declines and Claude Opus 4.8 replies, sticky routing is what keeps the follow-up messages on Claude Opus 4.8. The term applies to server-side fallback only; client-side fallback uses a fallback state for the same job. Claude Haiku 5.5 has no server-side fallback at all.